A principal investigator drafting a grant wants evidence that setbacks in her kind of project can lead somewhere, along with something concrete her team can use when one happens.

The Adversity Preparation phase (Skill 6) of the scientific-problem-selection workflow in Anthropic's Bio-Research plugin supplies both a reading plan and a set of outputs. Its Literature Integration Point 5 directs the search toward historical examples of productive pivots, how others capitalized on adversity, and which second-generation projects emerged from failures.

The phase ends with four deliverables: an anticipated crisis catalog, upgrade strategies for each crisis in it, a project ensemble map showing the family of related projects, and resilience rituals and protocols. She can gather the pivot examples as she works, then build the catalog and attach an upgrade strategy to every entry.